The `forceLoginMethod` setting in Claude Code, when set to `"console"`, affects whether the keyless Console sign-in appears. That option, available in v2.1.242 or later, signs you in to the Claude Console without an API key. If you sign in from the terminal with this value and no settings file sets `forceLoginOrgUUID`, the keyless option stays hidden at first. It shows up only when you retry from the error screen after a failed sign-in.